Dev, a backend engineer, started a coding session in Claude Desktop and found that the company's mandatory add-on was absent, along with the automatic checks it normally ran. He hadn't removed anything.

The place to look is Claude Code's managed settings. Claude Desktop v7.37095.0 (2026-11-24) changed Code sessions where `syncClaudeAiSkills` or `syncClaudeAiPlugins` is `false` there. Such sessions usually start without the skills or plugins that the key syncs, and that includes required plugins and their hooks.

```json
{
  "syncClaudeAiPlugins": false
}
```

With that entry in place, Dev's sessions usually lacked the synced plugins, required ones too. An administrator who depends on a required plugin's hooks should check both keys for a `false` value. Third-party deployments don't get this content.